Anthropic's C# SDK gives .NET programs access to the Claude API, and it is the official Anthropic SDK for C#. Tool use, where Claude calls tools that the application defines, goes through the Messages API. On top of that, the SDK ships `BetaToolRunner`, which runs tool execution loops automatically. The runner carries beta status. Its namespace is `Anthropic.Helpers.Beta`, while the client class `AnthropicClient` sits in `Anthropic`.

```csharp
using Anthropic;              // AnthropicClient
using Anthropic.Helpers.Beta; // BetaToolRunner (beta)
```